# Questions and answers: starting raw capture in the Zoom Windows Meeting SDK

These answers draw on the Windows raw video capture guide in the Zoom plugin for Claude. Raw recording and raw streaming are the SDK's two ways of giving an app raw meeting data.

**Why is there no file on disk after `StartRawRecording()` succeeds?**
The call does not create one. It only switches on raw data capture through SDK callbacks, and it must be made before raw recording can capture video. Raw Recording also disables local `.mp4` recording for the SDK user. The host can still cloud record.

**What does `SDKERR_WRONG_USAGE` suggest?**
Permissions may be missing. Starting raw recording takes host or co-host permissions, or special SDK app privileges.

**What order do the calls go in?**
The guide's C++ pattern obtains an `IMeetingRecordingController`, confirms that `CanStartRecording(false, 0)` returns `SDKERR_SUCCESS`, calls `StartRawRecording()` and checks that result too. It then sleeps for 500 milliseconds while recording initializes.

```cpp
IMeetingRecordingController* recordingCtrl = 
    meetingService->GetMeetingRecordingController();
SDKError canStart = recordingCtrl->CanStartRecording(false, 0);
// return unless canStart is SDKERR_SUCCESS
SDKError err = recordingCtrl->StartRawRecording();
// return unless err is SDKERR_SUCCESS
std::this_thread::sleep_for(std::chrono::milliseconds(500));
```

**What if the app has streaming permission instead of recording permission?**
It uses the live stream controller, and the subscription process afterward is the same as for raw recording.

```cpp
IMeetingLiveStreamController* streamCtrl = meetingService->GetMeetingLiveStreamController();
SDKError err = streamCtrl->StartRawLiveStream();
```

**Will participants notice the difference?**
They will. With Raw Streaming, other participants see a "live streaming" notification rather than a "recording" notification.